To decide whether a trial event falls outside what was anticipated, its nature, severity or frequency is weighed against two reference points. One is the set of research procedures described in protocol-related documents like the IRB-approved protocol and the informed consent document; the other is the characteristics of the population under study. This is how FDA-Clinical-Protocol-Template.md, in the clinical-trial-protocol skill of anthropics/healthcare, presents the "unexpected" criterion of the Office for Human Research Protections (OHRP) definition of an unanticipated problem.